**Catching foreign geometry in a Fusion estimating model**

Foreign geometry, meaning bodies or sketches that the modeling step did not create, invalidates the step for a quote line. One sign appears at the start: a fresh document whose read-only listing shows any body or sketch indicates that the add-in is replaying an earlier script, and work stops while the user is asked to restart Fusion. After the build, each new item must match by name something the step made; otherwise the step fails, both lists are kept, and a Fusion restart is requested. These are the two C2 integrity checks in the rfq-to-quote skill of Claude for Manufacturing.